**The underlying agent stays editable during a workflow run**

The underlying agent in Claude Managed Agents (beta) accepts updates even while one of a session's workflow runs is open. A workflow run is one execution of a multi-agent program that the agent wrote. The session keeps its own copy of the agent, so a successful edit to the underlying agent leaves that copy as it was. The restriction applies to the session's own `agent` field (`Agent` in C# and Go): updating it returns 400 with `error.details.error_code: "workflow_run_open"` until the runs end.